**Verifying a Python MCP server**

Syntax in a Python Model Context Protocol (MCP) server can be verified by running `python -m py_compile your_server.py`, where `your_server.py` stands for the server file. After that check, the server is tested with MCP Inspector, the same tool recommended for TypeScript servers. This pair of steps is the Python guidance under "Build and Test" in Phase 3 of mcp-builder, the skill Anthropic publishes in its anthropics/skills repository on GitHub.